A paralegal-turned-developer at a small firm built a tool that attaches a 200-page contract PDF to each question she sends to Claude, along with a few search results from the firm's archive. She assumed attachments sat somewhere off to the side and only her short question counted toward any limit.

That assumption is wrong. Documents and search results sent to Claude go into Claude's context window, the limited space that holds what a request gives Claude to work with, measured in tokens. A long PDF takes up many tokens there, so her contract uses room that her question and search results also need.

She should treat every file and search result as having a token cost. The Claude Academy course on giving Claude the right context teaches how to know that cost in tokens and fit the material inside the window.